A script that fetches `deploy.completed` events for the region `us-west1` needs four things back from the MCP server: the events themselves, a position to resume from, whether to ask again immediately, and when to ask next. The MCP Inspector CLI prints the last three as `cursor`, `hasMore` and `nextPollMs` alongside the events. They come from a single call to `events/poll`, which works only on protocol 2026-07-28 or later against a server that advertises the Events extension:

```bash
mcp-inspector --cli https://example.com/mcp --protocol-era modern \
  --method events/poll --event-name deploy.completed \
  --event-arg region=us-west1 --cursor "$CURSOR"
```